In a Compliance API Security posture activity whose `action` is `attested`, an `actor` of type `user_actor` identifies the person who attested, that is, who recorded a statement about a security control. The identifying fields are `user_id` and `email_address`, and the example also shows `ip_address` and `user_agent`. For such an activity, `created_at` is the time of the attestation.

```json
{
  "created_at": "2026-10-20T15:04:00.220114Z",
  "actor": {
    "type": "user_actor",
    "email_address": "priya@example.com",
    "user_id": "user_01WxYzAbCdEfGhJkMnPqRsTu",
    "ip_address": "192.0.2.34",
    "user_agent": "Mozilla/5.0..."
  },
  "action": "attested"
}
```